On Monday a logistics planner named Tobias brought his claude.ai chats into Claude Desktop on third-party (3P), the mode that uses his company's own inference provider. On Wednesday he started a new conversation about carrier rates on claude.ai, and on Friday he could not find it in the desktop app. He suspected a broken sync.

Nothing is broken, because import in Claude Desktop on 3P does not keep the two places in sync. Each import is a one-time copy, and new activity on claude.ai after it does not appear in Claude Desktop unless he imports again. To get Wednesday's conversation, Tobias goes to **Settings > Import & export**, clicks **Import…** and runs the **Import from Claude** wizard once more. The second import from claude.ai creates no duplicates, although any chats and projects he deleted in Claude Desktop since Monday's import will come back.